**Where is the switch for dynamic filtering?**

*Can't find a flag to enable result filtering for Claude API web search. What am I missing?*

Nothing is missing. Dynamic filtering, in which Claude writes and runs code to filter search results before they enter the context window, is built into `web_search_20260209`, `web_fetch_20260209` and later versions. It activates automatically on Claude 4.6 and later models, Fable and Mythos included. These declarations are enough:

```json
{
  "tools": [
    { "type": "web_search_20260318", "name": "web_search" },
    { "type": "web_fetch_20260318", "name": "web_fetch" }
  ]
}
```

You pass no beta header, and you don't declare the `code_execution` tool separately for filtering. If your application needs code execution for its own work, such as data analysis, add `code_execution_20260120` or later alongside these web tools.